**I'm fetching a prompt with `prompts/get` in the MCP Inspector CLI. Do I need to quote numeric-looking arguments so they don't get converted, the way tool arguments can be?**

No extra quoting is needed. `--prompt-args` uses the same `key=value` shape as `--tool-arg`, but prompt arguments are always strings, so the MCP Inspector CLI sends each value verbatim. `price=1.50` is delivered as `"1.50"` with its trailing zero intact, and `q=` is delivered as the empty string `""`.

```bash
mcp-inspector --cli <server> --method prompts/get --prompt-name myprompt \
  --prompt-args price=1.50
```

`--prompt-name` is required for `prompts/get`, while `--prompt-args` is optional. The placeholder `<server>` is your server command, URL or config selection.